Owen built a progress bar for video exports in his MCP client. It stops listening once the reply to a request arrives, and he worries that long background jobs will break that assumption.

The Model Context Protocol proposal SEP-1686 (Tasks, created 2025-10-20) keeps progress notifications tied to the initial request's lifecycle. Progress tokens must be associated with an in-progress operation, and although "operation" is not formally defined, it is understood as bounded by a request/response pair. Returning task metadata in a synchronous response would have stretched that meaning to tasks outliving the pair, so the proposal signals creation with `notifications/tasks/created` instead. Future task-based progress can be associated through the `modelcontextprotocol.io/related-task` metadata key, and the authors recommended that a future SEP clarify "operation".

Owen's assumption holds in that design, which is a historical record of the experimental tasks feature in the `2025-11-25` specification.